# Writing the start of Claude's answer yourself

To constrain part of a response in the Claude Messages API, a developer can write its opening words and let the model pick up from there. Ending the `messages` array with `{"role": "assistant", "content": "The best answer is ("}` makes the generated content follow directly after the open parenthesis. Not every model accepts this, and those that don't respond with a 400 error when the conversation ends in a partial `assistant` response. The technique is called prefill.